**Q: Which other MCP community groups overlap with the tool annotations work, and on what?**

The MCP Tool Annotations Interest Group names two related groups. The first is the Security IG, another Model Context Protocol Interest Group. Trust and sensitivity annotations, proposed in SEP-1913 (an SEP is a proposal to change the MCP specification), fall within the interests of both groups. The second is the Skills Over MCP WG, a Working Group. The connection there is that skill-level metadata may interact with tool annotations when it comes to discovery and filtering. Someone following SEP-1913 therefore has reason to watch the Security IG too, while skill metadata questions touch the Skills Over MCP WG.